**Why `/pdf-viewer:fill-form` instead of programmatic form filling**

The `/pdf-viewer:fill-form` command, from Anthropic's PDF Viewer plugin, lists three reasons to choose it over programmatic form filling. The first is visual confirmation: the user sees each value land in the right box, "not just a success message". The second concerns unnamed or unlabeled fields, which can be identified by looking at a screenshot of the rendered page. The third is easy correction, either directly in the viewer or by asking Claude to fill the fields again.